# Code review: a bootstrap `skills` array for Claude for Microsoft 365

A bootstrap endpoint supplies admin-provisioned skills to the Claude for Microsoft 365 add-in on third-party platforms. Each failed skill produces an OpenTelemetry warning, `Bootstrap skill failed to load`, with a `reason`. This draft response has several defects.

```json
{
  "skills": [
    { "name": "budget", "description": "Budget layout", "url": "http://skills.example.com/budget.zip" },
    { "name": "memo", "description": "Memo format", "url": "https://skills.example.com/memo.zip", "sha256": "9f2c" },
    { "name": "deck", "description": "Slide rules" },
    { "name": "tone", "description": "House tone", "content": "# Write plainly!" }
  ]
}
```

**`budget`:** The `url` uses plain HTTP, so the reason is `url_refused`. Point the HTTPS replacement at the final address. A redirect usually surfaces as `TypeError`, as do missing CORS headers and a host that the network blocks.

**`memo`:** Four characters are not a SHA-256. Anything other than 64 hexadecimal characters gives `sha256_malformed`. A well-formed value that differs from the file's hash gives `sha256_mismatch` instead, and that comparison applies both to downloads and to the decoded bytes of inline `content`.

**`deck`:** With nothing to load from, this entry reports `spec has neither content nor url`. Empty values for both fields have the same result.

**`tone`:** The text isn't valid base64, which lands in the catch-all `other_error`. Look in `exception.type` for the name of the error.

**Retirement branch:** The author plans to withdraw all skills by returning a response that omits `skills`. That has no effect, because the add-in holds on to its current skills when the key is absent. Send an empty array:

```json
{ "skills": [] }
```